Capitalization and operators are what separate four Anthropic SDKs when code reaches for Claude rate limits. Go and C# capitalize each segment after `client`, giving `client.Organization.RateLimits` for the organization and `client.Organization.Workspaces.RateLimits` for workspaces. TypeScript starts segments in lower case: `client.organization.rateLimits` and `client.organization.workspaces.rateLimits`. PHP uses the TypeScript names joined by arrows, as `$client->organization->rateLimits` and `$client->organization->workspaces->rateLimits`. In every case the destination is the Rate Limits API, whose endpoints take Admin API credentials.